The `create` method under `$client->beta->vaults` in the Anthropic PHP SDK returns a new Claude Managed Agents (beta) vault, a container for MCP server credentials. It accepts `displayName`, a label for the vault, and `metadata`, an array that can carry your own end-user ID. The ID of the returned object begins with `vlt_`.

```php
$vault = $client->beta->vaults->create(
    displayName: 'Alice',
    metadata: ['external_user_id' => 'usr_abc123'],
);
echo $vault->id . "\n"; // "vlt_01ABC..."
```